**Beta files in Rust: which calls and which return types?**

*Need upload, download and cleanup. Quick rundown, please.*

The Anthropic Rust SDK puts five methods on `client.beta().files()`:

| Method | Endpoint | Awaited type |
| --- | --- | --- |
| `upload(FileUploadParams)` | `POST /v1/files` | `BetaFileMetadata` |
| `retrieve_metadata(FileRetrieveMetadataParams)` | `GET /v1/files/{file_id}` | `BetaFileMetadata` |
| `list(FileListParams)` | `GET /v1/files` | `Page<BetaFileMetadata>` |
| `download(FileDownloadParams)` | `GET /v1/files/{file_id}/content` | `ByteStream` |
| `delete(FileDeleteParams)` | `DELETE /v1/files/{file_id}` | `BetaDeletedFile` |

Fetching a file is split in two. `retrieve_metadata` returns the file's metadata, and `download` uses the `/content` path to return the content as a `ByteStream`.